The full `model` config object in Managed Agents (beta) pairs a model `id` with three settings. `speed` takes a value such as `"fast"`, `effort` takes a level such as `"high"`, and `inference_geo` takes `"us"` or `"global"`. On agent create, a plain model string may stand in for the object, and that shorthand runs at `standard` speed.

```python
# Python values for `model` on client.beta.agents.create
shorthand = "claude-opus-5-6"                          # standard speed
fast = {"id": "claude-opus-5-5", "speed": "fast"}
effort = {"id": "claude-opus-5-6", "effort": "high"}
geo = {"id": "claude-opus-5-6", "inference_geo": "us"}
```